A demo starts in four minutes, and Sofia has just patched a bug in her dashboard's date filter. She wants a second opinion before she shares her screen, so how long the check takes decides which one she can use.

In Claude Code, the local `/code-review` command finishes in seconds to a few minutes, which can fit her window. `/code-review ultra` starts ultrareview, a research preview review by many agents in a cloud sandbox, and it takes roughly 5 to 15 minutes, too long for this moment.

Sofia runs `/code-review` now. After the demo, when her larger filter redesign is ready to merge, she can launch `/code-review ultra`. It runs as a background task, so she can keep working in her session during the wait and use `/tasks` to see whether the review has finished.